An event planning agent checks venue calendars, caterer menus and weather through a chain of tools. Testers report long silent gaps between steps, and the developer has started writing canned lines such as "Still working" to cover them. The Claude API has something more informative: progress updates, which are notes that Claude writes between tool calls. On the models that write them, these notes come back as thinking blocks and not as `text` blocks, and those thinking blocks are empty by default. An interface that prints only `text` blocks, or that leaves the default in place, therefore shows nothing between calls. The fix is to show the progress updates in the agent's activity feed. The developer should first confirm that the agent's model is one that writes them.